A university lecturer is updating her course on how software gets planned, built and shipped, and she wants to know whether 2026 is expected to differ from 2025. Anthropic's 2026 Agentic Coding Trends Report addresses this in "Foundation trends: The tectonic shift," where Trend 1 is titled "The software development lifecycle changes dramatically." The software development lifecycle (SDLC) is the sequence of stages from requirements through coding, testing, release and feedback.

The report separates the two years. In 2025, it says, agentic AI changed how a large swath of developers write code. For 2026 it offers a forecast: the year is poised to be the one when the systemic effects of that shift reconfigure the SDLC and reshape software engineering roles. She can teach the 2025 statement as Anthropic's account of what happened and the 2026 statement as its prediction.